**Changing a Claude Code mod with `--plugin-dir`**

The `--plugin-dir` flag loads a plugin directory for one Claude Code session without installing it. Pointed at the directory of an existing mod (a plugin whose hooks module holds functions that Claude Code calls on events), it makes Claude's edits load in that same session:

```bash
claude --plugin-dir ./first-mod
```

After you ask for a change, Claude edits the hooks module, runs `claude plugin validate`, and fixes whatever the validator reports. The mod reloads once Claude's turn ends, so the new behavior is ready to try right away. Mods call for Claude Code v2.1.287 or later.